The browser toolset class (beta) in the Claude Python and TypeScript SDKs is the recommended place to begin with the browser use tool, which lets Claude drive a browser that your application runs. The SDK's tool runner, the beta helper that executes tool calls for you, can drive this class. Handling each browser call by hand is the alternative route. The class is documented at `https://platform.claude.com/docs/en/agents-and-tools/tool-use/browser-use-sdk.md`.